Coaches using a rowing-club training app want Claude's workout feedback to appear as it is written, not in one block at the end. The developer calls Claude through a Google Cloud project and currently fakes the effect by revealing a finished reply word by word.

Streaming, which delivers the response while it is being generated, replaces the trick. How to request it depends on the offering.

On Claude Models on Google Cloud (Anthropic managed), where Anthropic operates the Claude API, streaming is a field in the request body:

```json
"stream": true
```

On Claude Models on Google Cloud (Google managed), where Google operates Claude models as part of Agent Platform, streaming has a separate endpoint. The request URL ends in `:streamRawPredict` instead of `:rawPredict`.

A rowing app whose requests go to `claude.googleapis.com` is on the Anthropic managed offering and needs the body field.